**inventory-planner: four urgency statuses**

inventory-planner, in Anthropic's Small Business plugin, compares each item's days of cover (how long current stock will last) with the vendor's lead time and assigns one of four statuses:

- **Past the point of no return:** lead time exceeds days of cover, so the item is already going to stock out.
- **Order now:** cover is within lead time plus a safety buffer.
- **Order soon:** comfortable, but on the next cycle.
- **Fine:** no action.

The skill makes this comparison because what matters is whether there is still time to order.